**Q: I'm new to equity research reports. Since the Investment Summary sits on page 1, I assume the initiating-coverage skill has Claude write it first and build everything else around it?**

It's the reverse. The initiating-coverage skill in Anthropic's financial-services repository marks the Investment Summary "WRITE LAST" in Task 5, the final report-assembly task. Although it is the Page 1 content, Claude is instructed to write it only after the full analysis is complete, since it is meant to be a complete synthesis of all findings. The required length is 500-700 words, laid out as 3-4 detailed bullets, each under a bold header. In Step 4's writing order it follows the Investment Thesis, the Risk Assessment, and the Price Target & Recommendation.